**Existing API keys after seats flip to Claude Enterprise**

An admin preparing for the retirement of Standard and Premium seats on Claude Enterprise may ask whether keys already in use will break. They will not: every existing API key still functions once the seats become Claude Enterprise seats. On migration day the seat type labels and billing line item names change, while access and keys remain among the things that stay the same. Seat types are not referenced at all by the API in question, the Compliance API.